Last week, the IT manager of a car-wash chain tightened which outside apps staff may connect to their Google accounts. A newly added developer on the membership chatbot expected a permission prompt when opening Claude's web console and got a block page instead.

The chatbot runs on Claude Models on Google Cloud (Anthropic managed), whose Claude Console counts as a third-party app for Google. The setting to look at is **Unconfigured third-party apps**, found in the Google Admin console at **Security > Access and data control > API controls > Settings**. With any value other than **Allow users to access any third-party apps**, Google can block people in place of showing the consent screen. An administrator with the **Service Settings** privilege lifts the block by allowing the Claude Console app. An administrator who restricts Google services might also need to allow it.